**Q: What's the `headers` field for on the web search entry, if the API key isn't supposed to go there?**

In Claude Desktop on 3P, a `managedMcpServers` entry with `server` set to `websearch` can carry a `headers` object that maps header names to values. It exists for static routing and tenant headers, and the app sends them only to the server's own origin.

```json
{
  "name": "internal-search",
  "server": "websearch",
  "provider": "custom",
  "customUrl": "https://search.example.com/query",
  "headers": { "X-Example-Tenant": "team-a" }
}
```

The header name above is only an illustration; use whatever your service expects. Credentials do not belong in `headers`. API keys and other auth values go through the headers helper script, set in `headersHelper`, which prints the auth header as a JSON object.